Adding resources to a Claude Managed Agents session while it is running is done with `sessions.resources.add`, and the tutorial that teaches it, together with grounding an agent in a codebase, is CMA_explore_unfamiliar_codebase. Steering an agent over multiple turns is a separate lesson. It runs from an issue through the fix, the pull request, CI and review to the merge, recovering when something goes wrong partway along the chain, and it is taught in CMA_orchestrate_issue_to_pr.